A Google Calendar tool marked **Needs approval** doesn't guarantee that Claude asks first. In one permission mode, Claude can go ahead with the change unless an automated check flags it as risky, and the check doesn't catch every risky action. That mode is **Auto**, and a new conversation may already be in it when you begin. In Cowork, choosing **Skip all approvals** means you lose the automated check as well. Claude may still request approval in Auto on Team and Enterprise plans.